**Q: What comes back after a successful upload to Claude's files endpoint? I need to define a type for it.**

`POST /v1/files`, the Upload File method in the Claude API's beta Files section, responds with a `BetaFileMetadata` object. Here is the example 200 body:

```json
{
  "id": "file_011CNha8iCJcU1wXNR6q4V8w",
  "created_at": "2025-04-15T18:37:24.100435Z",
  "filename": "document.pdf",
  "mime_type": "application/pdf",
  "size_bytes": 102400,
  "type": "file",
  "downloadable": false,
  "expires_at": "2025-05-15T18:37:24.100435Z",
  "scope": {
    "id": "id",
    "type": "session"
  }
}
```

That gives you nine top-level fields: `id`, `created_at`, `filename`, `mime_type`, `size_bytes`, `type`, `downloadable`, `expires_at` and `scope`. Note that `scope` is a nested object with its own `id` and `type`, separate from the top-level fields of the same names.